A crossword-construction tool has called `claude-sonnet-4-6` for a year, and its developer now wants an agent that runs code to validate grids. She assumes she must change models first and has been putting the work off.

No change is needed: Claude Managed Agents (beta, header `managed-agents-2026-04-01`) supports `claude-sonnet-4-6`. The full set of supported model IDs is:

- **Fable:** `claude-fable-5-2`, `claude-fable-5-1`, `claude-fable-5`
- **Mythos:** `claude-mythos-5-2`, `claude-mythos-5-1`, `claude-mythos-5`, `claude-mythos-preview`
- **Opus:** `claude-opus-5-6`, `claude-opus-5-5`, `claude-opus-5`, `claude-opus-4-8`, `claude-opus-4-7`, `claude-opus-4-6`, `claude-opus-4-5-20251101`
- **Sonnet:** `claude-sonnet-5-6`, `claude-sonnet-5-5`, `claude-sonnet-5`, `claude-sonnet-4-6`
- **Haiku:** `claude-haiku-5-5`, `claude-haiku-4-5-20251001`

She can keep her current ID for the agent or pick another from the list, copying it exactly. Two of the IDs end in a date, `claude-opus-4-5-20251101` and `claude-haiku-4-5-20251001`, while the rest do not.